**Q: A user clicked "Allow for all tasks" on a Microsoft 365 write tool in the Claude tab. Surely that applies only while they're at the keyboard, and not to scheduled runs?**

It reaches scheduled runs too. In the Claude tab of Claude Desktop on third-party (3P) 20.12914.0 or later, a user's **Allow for all tasks** approval for a Microsoft 365 write tool also covers the runs of scheduled tasks, which are saved prompts that run even when the user is away.

As the administrator, you can stop that approval from covering scheduled runs in either of two ways:

- Set `mcpScheduledTaskApprovalLifetimeDays`.
- Set `mcpPersistentAlwaysAllowEnabled` to `false`.